Finding a person in a Mac's contacts is something the Claude Duet desktop app doesn't do so far. It differs in this from events and reminders, which Claude can read and change once allowed on Pro, Max, and Ultra plans in the United States. Looking up contacts remains a feature that is not yet in Claude Duet for Mac.